**My network blipped while a Managed Agents reply was streaming in piece by piece. How do I ask for the fragments I missed?**

There is no way to re-request them. The `event_delta` fragments of Claude Managed Agents live previews have no replay after a dropped connection. What you can recover is the buffered events emitted during the gap, such as a complete `agent.message`, using the consolidation pattern: reopen the stream, fetch the event history, and dedupe the two by event ID. With the Python SDK, the two calls go in this order:

```python
stream = client.beta.sessions.events.stream(session_id=session_id)
history = client.beta.sessions.events.list(session_id=session_id)
```

Process the history first, skipping events that have no `processed_at` because those are still queued. Then read the stream and ignore any `id` you have already seen.